**Q: My support agent makes lots of tool calls, and every turn costs more input than the last. I've seen that the Python SDK can summarize history automatically, but is the drop big enough to notice?**

It was in the Claude Cookbook tutorial "Automatic context compaction" from November 24, 2025. That example used SDK-based compaction, which swaps the conversation history for a summary once token usage passes a threshold. It ran on the beta tool runner of the Anthropic Python SDK (0.74.1 or later), with the model, tools and messages defined earlier:

```python
runner = client.beta.messages.tool_runner(
    model=MODEL,
    max_tokens=4096,
    tools=tools,
    messages=messages,
    compaction_control={
        "enabled": True,
        "context_token_threshold": 5000,
    },
)
```

Turn 16 sent 4,934 input tokens. The first compaction followed, and turn 17 sent 1,774. Those figures come from one ticket-processing run with a 5,000-token threshold; the default threshold is 100,000. If you use Opus 4.6, server-side compaction is the recommended option.